**Q: We have a CMEK organization. Can we use structured outputs with a Claude Mythos model if we go through a different cloud?**

The limit is defined by organization type and model family, not by platform. In a CMEK organization, structured outputs are not available for Claude Fable or Claude Mythos models, and strict tool use is excluded in the same way.

Outside that combination, both features are GA on all five platforms: the first-party Claude API, Claude Platform on AWS, Amazon Bedrock, Google Cloud Vertex AI and Microsoft Foundry. The exception names only the Fable and Mythos families, so for a CMEK organization that needs structured outputs or strict tool use, the thing to change is the model.